**Q: Newbie here. Linear gave me a string starting with `lin_api_`, and the vault examples I've seen are full of refresh tokens and client secrets. Where do I get those?**

You don't need them. Those fields belong to OAuth credentials. For an MCP server that accepts a fixed API key or personal access token, Claude Managed Agents vaults (beta) have the `static_bearer` type, which has no refresh flow. In Python, with `vault` being the vault you already created for the user:

```python
bearer_credential = client.beta.vaults.credentials.create(
    vault_id=vault.id,
    display_name="Linear API key",
    auth={
        "type": "static_bearer",
        "mcp_server_url": "https://mcp.linear.app/mcp",
        "token": "lin_api_your_linear_key",
    },
)
```

The `auth` object has three entries: `type`, `mcp_server_url` for the server the key belongs to, and `token` for the key itself.